**Only a `requested` line after a finished turn**

In Claude Desktop's diagnostic report, a `cli_api_auto_mode_server_check` entry that consists of only a `requested` line, after a turn that finished, means that no action in the turn got a verdict, the model provider's decision on an Auto mode action. Check the LLM gateway's logs for errors on the requests that asked for the review. Handle a `500` or `502` like the `beta_rejected` reason, by finding out whether the gateway or the provider refused the request. With no errors in the logs, start a new session and ask for an action that Auto mode reviews.